**Getting a complete list of Claude's standing work in a channel**

If you ask Claude Tag in Slack which routines it has and the answer looks short, check where you asked. A plain-language question such as "what routines do you have set up in this channel?" sent inside a thread puts that thread's routines at the top, and the channel's other routines may be omitted. Routines are the recurring jobs Claude runs for a channel. Two approaches bring back all of them: word the request as "every routine in this channel", or send the command that covers the channel from any location.

```text
@Claude !scheduled
```